**Q: Setup commands for the Managed Agents road trip planner?**

There is a guided route and a manual one. For the guided route in the anthropics/claude-quickstarts repository, run the following, and the `claude` command reads `skill.md` and drives the rest:

```bash
cd managed-agents/roadtrip-planner
npm install
claude "walk me through setting this up"
```

To finish by hand instead, run these from the same directory:

```bash
ant auth login            # or put ANTHROPIC_API_KEY in .env
cp .env.example .env      # fill in NATIONAL_PARK_SERVICE_API_KEY and WINDY_API_KEY
./agents/setup.sh
npm run dev               # http://localhost:3000
```

The two values you add to `.env` are the National Park Service and Windy vendor keys. `./agents/setup.sh` creates the environment, the vault and two agents, then adds the two credentials. The app is served at http://localhost:3000.